**`toolset_name`: finding computer use calls in a response**

`toolset_name` is the field that marks a `tool_use` block as belonging to a toolset. Calls from Claude Platform's computer use toolset (`computer_toolset_20260801`) carry the value `"computer"`. In Python, iterate over `response.content` from Claude's message and keep blocks whose `type` is `"tool_use"` and whose `toolset_name` is `"computer"`. If the request declares other tools, route their calls separately.

```python
for block in response.content:
    if block.type != "tool_use" or block.toolset_name != "computer":
        continue
    print(block.name, block.input)
```